**Read-only or read-write GitLab access in Claude Tag**

Whether Claude can only look at GitLab or can also write to it depends on the token that the admin creates for the Claude Tag GitLab connector. To keep Claude read-only, the token should carry the `read_api` scope. When Claude needs to write as well as read, the scope to grant is `api`. This decision is made on the GitLab side, while creating the token.